Mira runs a small ceramics studio in Leipzig, set up as a UG, and spends her Sunday evenings hunting for receipts and typing invoices. She wonders whether Claude could take over some of that paperwork.

The Claude marketplace lists a connector called Legistry for this kind of work. It is aimed at two German company forms, the GmbH and the UG, and covers company formation, bookkeeping and annual financial statements (Jahresabschluss). Its listing names three everyday jobs: looking up bookings and receipts, writing invoices, and preparing filings for the Finanzamt (tax office) and the Gewerbeamt (trade office).

Mira's studio is a UG, so it falls within that scope. The listing at claude.com/marketplace/plugins/legistry has an "Add to Claude" button. She also needs a Legistry account that holds at least one company.